**Q: Claude API web search gave me `"content": []`. Failure? Which error code means "nothing found"?**

It isn't a failure, and no error code covers that case. An empty list in a `web_search_tool_result` block means that the search ran successfully and matched nothing:

```json
{
  "type": "web_search_tool_result",
  "tool_use_id": "srvtoolu_a93jad",
  "content": []
}
```

A real tool error looks different: `content` is one object with the type `web_search_tool_result_error` and an `error_code`. Your code therefore has three outcomes to tell apart: a list with results, a list with none, and an error object. Avoid a plain truthiness test such as Python's `if not content`, if that branch reports a failure, because it would mislabel successful empty searches.